All of Samuel's service secrets sit in one secret manager, and the machines on his consulting firm's build network can read the whole store. He now plans to run Claude Code sessions on self-hosted runners behind the self-hosted Agent Proxy, which is in public beta.

Read access that wide is ruled out. Identities that sessions can use, meaning the runners' identity, the proxy's cloud identity, and credentials in Claude Tag bundles or the secrets file, must not be able to read the secrets that the proxy, the runners, or the orchestrator use. The orchestrator is the machine that starts on-demand runners.

Two exceptions remain. The proxy may read its own secrets, and each runner may read the secret it starts with. Samuel narrows his grants to match, so a runner can fetch its starting secret but not those of the proxy or the orchestrator.